**Every morning I stare at the screen trying to remember what I did yesterday before our daily sync. Can Claude Cowork write that update for me?**

It can, with the `/standup` skill. That skill generates a standup update from recent activity, which spares you piecing it together from memory. It comes with the Engineering plugin for Claude Cowork, so add that plugin and then run:

```
/standup
```

The same plugin includes `/incident-response`, which handles triage, communication, and postmortem writing, and it also covers code review, architecture decisions, and technical documentation. The plugin works with your existing tools or standalone. One caveat is that it may not be available yet if your admin manages plugins.